Ten minutes after the Primary Owner applied the unified HIPAA configuration at his clinical research organization, Malik, an Owner, wants to finish enabling research tools for the lab staff before lunch.

He has to wait. When setting up Claude Science (beta) in a HIPAA organization, an Owner does the next step at least an hour after the configuration is applied. Malik then goes to **Organization settings > Capabilities** and turns on two settings in this order:

1. **Cloud code execution and file creation**
2. **Chat and Cowork unified**

Turning on **Chat and Cowork unified** gives it to everyone with a User, Admin or Owner role, so he decides beforehand who should get it. Leaving members out requires moving them to custom roles first. Claude Science isn't covered under the Business Associate Agreement, and protected health information must be kept out of it.